`managed-agents-2026-04-01` is the beta header required for cloud environments in Claude Managed Agents. A cloud environment is a `type: cloud` configuration for the sandbox where an agent runs, created once and then referenced by ID when sessions start. The feature is in beta on every model, and this value is the only required beta header listed for it.